`multiagent_20261001` is a `type` of the Managed Agents `multiagent` configuration with three members: `advisor`, `subagents` and `workflows`. Each one is switched independently through `type: "enabled"` or `type: "disabled"`. An enabled `advisor` carries a `model` that the session's primary thread can consult mid-turn, and a disabled `advisor` means the agent has none. The Claude API's `POST /v1/agents` (beta, `anthropic-beta: managed-agents-2026-04-01`) can return it like this:

```json
{
  "type": "multiagent_20261001",
  "advisor": {"type": "enabled", "model": "<advisor model id>"},
  "subagents": {"type": "disabled"},
  "workflows": {"type": "disabled"}
}
```